**When I want Claude to look at one file's changes, I copy the diff out of the Claude Code diff dialog and paste it into my prompt. That's the only way, right?**

No, the dialog can attach the diff for you. In Claude Code's classic renderer, run `/diff` to open the diff dialog and follow these steps:

1. Make sure you're in the `Current` view, the one that shows the working tree.
2. Select the file with Up and Down, and press Enter to open its diff.
3. Press Tab until the `ask` button is highlighted.
4. Press Enter.

That file's diff is now attached to your next prompt, so you can type your question and send it. If you're looking at a turn view such as `T1` or `T2`, switch back to `Current` in the `source` picker first.